**Q: Say I've finished a backtest in TextToQuant and I like it. Can I show it to a friend or take the strategy elsewhere? Is there anything for watching the market too?**

Both are covered. According to its Claude marketplace listing, the TextToQuant plugin lets you share any backtest run as a public interactive report, so keep in mind that the shared version is public. You can also export a strategy to Pine Script. For watching the market, the plugin can scan the crypto market and set alerts, all from Claude. Crypto is the market that the listing names for scanning.